The OAuth tokens in Linked billing (Claude Platform OAuth, beta) are handed over exactly once, in the code exchange response from `auth.claude.com`. If you asked for a refresh token, getting it a second time requires unlinking the customer and having them link again. Requests that bill as your operator service account work without these tokens. Save them regardless, because using a separate credential for each customer depends on having them.